**A colleague told me that Similarweb in Claude only reports traffic numbers and says nothing about who the visitors are. Is she right?**

She is mistaken. The Similarweb plugin for Claude lists six tools whose names concern a website's audience:

- `get-websites-audience-interests-agg`
- `get-websites-audience-overlap-agg`
- `get-websites-deduplicated-audience`
- `get-websites-demographics-agg`
- `get-websites-traffic-by-demographics-agg`
- `get-websites-geography-agg`

Their names refer to audience interests, audience overlap, deduplicated audience, demographics, traffic by demographics, and geography. The plugin's Claude marketplace listing also names exploring audience demographics as one of the things users can do with Similarweb's market intelligence data, alongside analyzing competitor traffic.